Hooks in Claude Code can travel with an extension instead of sitting in a settings file. For a hook that should apply only while a particular subagent (a helper that runs tasks in an isolated context) is running, define it in that subagent's frontmatter. To ship one along with a skill, use the skill's frontmatter. When the hook should be active whenever a plugin is enabled and shared as part of that plugin's bundle, the file to use is `hooks/hooks.json`.